**Worked example: reading one `skills/list` entry**

Suppose a host connects to a Model Context Protocol (MCP) server that offers Agent Skills, which are directories of workflow instructions centred on a `SKILL.md` file. The exchange below follows SEP-2640, the Skills Extension proposal created 2026-04-23. That proposal is Final and archived as accepted, so the current MCP specification is the authority on later changes.

The host sends:

```json
{"jsonrpc": "2.0", "id": 4, "method": "skills/list", "params": {}}
```

The result is shaped `{"resultType": "complete", "skills": [...]}`, with `skills` always required. One element of that array is:

```json
{
  "uri": "skill://acme/billing/refunds/SKILL.md",
  "frontmatter": {
    "name": "refunds",
    "description": "Process customer refund requests per company policy",
    "license": "Apache-2.0"
  },
  "resources": [
    {
      "uri": "skill://acme/billing/refunds/SKILL.md",
      "digest": "sha256:b2c3d4e5...",
      "size": 3871
    },
    {
      "uri": "skill://acme/billing/refunds/examples/email.md",
      "digest": "sha256:c3d4e5f6...",
      "size": 962
    }
  ]
}
```

The skill has two files. `SKILL.md` shows up twice, once as the entry's own `uri` and again as an item in `resources`, next to the supporting file `examples/email.md`.

Both items supply the three mandatory per-file fields. `uri` is where the file is addressed as a resource. `digest` is its SHA-256 digest, abbreviated here after the `sha256:` prefix. `size` measures raw content in bytes, so the instructions are 3871 bytes long and the example email is 962 bytes.

Now imagine the server generated the refund instructions dynamically. The entry would keep `uri` and `frontmatter` and replace the array with a string:

```json
"resources": "dynamic"
```

A host parsing entries therefore has to accept either an array or that string. Leaving `resources` out is not a third option, since an entry without the field is invalid.